**Q: Am I reading the Zoom plugin's latency advice right: action items have a target in seconds, but summaries wait until the call is over?**

That's right. The AI Integration guide in the Zoom plugin (partner-built folder of Anthropic's knowledge-work-plugins repository) sets a target latency of under 5 seconds for action item extraction and recommends processing the text paragraph by paragraph.

Summarization gets no figure in seconds. Its target is listed as "Post-meeting", and the recommendation is to process it after the meeting ends. Both tasks take a transcript as input in the guide, but action items are worked through in paragraph-sized pieces under a 5-second target, whereas the summary is generated once the meeting has finished.